# Questions and Answers: Handling Bad Input and Failures in Slash Commands

The answers below report the guidance of the command-development skill in the plugin-dev plugin (anthropics/claude-plugins-official) for Claude Code slash commands. In the code, `$1` is the first argument, and an exclamation mark before backticks runs bash.

**What should a command do before processing?**
It should validate its inputs and resources. The skill offers patterns for arguments, file existence, plugin resources and error handling.

**How is a wrong argument caught?**
The example deploy command tests the value against three allowed environments:

```markdown
!`echo "$1" | grep -E "^(dev|staging|prod)$" || echo "INVALID"`
```

A valid value lets the deployment proceed. For anything else, the command explains the valid environments and shows the usage `/deploy [environment]`.

**What if the user names a file that is not there?**
A `test -f` check prints one of two markers:

```markdown
!`test -f $1 && echo "EXISTS" || echo "MISSING"`
```

An existing file is processed through the file reference `@$1`. For a missing one, the example command says where the config file belongs, shows the expected format and supplies an example configuration.

**How does a command notice that a script failed?**
It adds a fallback marker to the call, here to a script under `${CLAUDE_PLUGIN_ROOT}`, the plugin's absolute path:

```markdown
!`bash ${CLAUDE_PLUGIN_ROOT}/scripts/build.sh 2>&1 || echo "BUILD_FAILED"`
```

After a successful build, the example command reports success and the output location. After a failed one, it analyzes the error output, suggests likely causes and provides troubleshooting steps.

**Which best practices cover validation?**
The skill names four: validate early in the command, provide helpful error messages, suggest corrective actions and handle edge cases gracefully.